"A workspace with EFS on" is Claude Platform wording for Enterprise Frontier Safeguards (EFS). On Amazon Bedrock, a platform serving Claude to its own end customers reads that phrase as the end customer's Bedrock project. Each EFS end customer has a project of their own in the platform's AWS account, linked to a user profile that identifies them to Anthropic, and EFS is turned on for that project.